**The end-customer ZDR eligibility check on Claude Platform**

The end-customer eligibility check is the step a company completes before it offers zero data retention (ZDR) to its own customers, whom Anthropic calls "end customers." The check, which applies to certain models, sorts those customers by two conditions. An end customer must have a direct agreement with the company, and it must meet Anthropic's eligibility criteria. Both conditions have to hold for the end customer to count as eligible.